An unfinished `server_tool_use` block is one whose `id` has no matching result block in the same Claude API response. It records a call to an Anthropic-run tool whose result will come in a later response, and no separate marker flags it. When the turn also contains client `tool_use` blocks, run those tools and reply with a user message of only `tool_result` blocks, keeping the `tools` array the same. With programmatic tool calling, also pass back the `id` from the response's `container` field.